"Am I getting the cheap version?" asks Tomasz, a sign maker who has connected no sales database and suspects his lead list will be second-rate. The lead-finder skill in Anthropic's Small Business plugin takes a different view. Its sourcing guide describes web research, the path used when Apollo is not connected, as "Slower, smaller, and often higher quality per row because each company was actually looked at." The trade-offs are stated plainly: the work takes longer and yields fewer rows. The guide's claim about quality is that it is often higher, not always. It also gives Claude a direct instruction, "Do not treat this as degraded output," so the list Tomasz receives through web research is meant to be handled as a proper result.